# Five mistaken beliefs about upgrading to Claude API version 2026-10-21

**"`@latest` gets me the newest `ant` CLI."** With the old Go path it does not. `go install 'github.com/anthropics/anthropic-cli/cmd/ant@latest'` goes on installing the newest v1 release and prints no error or warning. Version 2.0.0, the first to use `2026-10-21`, comes from `go install 'github.com/anthropics/anthropic-cli/v2/cmd/ant@latest'`. Homebrew users and people who download releases change nothing.

**"`composer update` will lift my PHP SDK to 1.0.0."** That command respects the version constraint the project already has. Reaching 1.0.0 takes `composer require "anthropic-ai/sdk"`.

**"In TypeScript, raising `@anthropic-ai/sdk` to 1.0.0 is enough."** Pre-v1 releases of `@anthropic-ai/bedrock-sdk`, `@anthropic-ai/vertex-sdk`, `@anthropic-ai/foundry-sdk`, `@anthropic-ai/aws-sdk` and `@anthropic-ai/google-cloud-sdk` depend on a core SDK below 1. Leaving one behind makes the package manager add a second, older `@anthropic-ai/sdk` for it. Their v1 releases require core v1 and belong in the same upgrade.

**"My C# packages installed cleanly, so they are compatible."** Earlier versions of `Anthropic.Bedrock`, `Anthropic.Vertex`, `Anthropic.Foundry`, `Anthropic.Aws`, `Anthropic.GoogleCloud` and `Anthropic.Mcp` install beside `Anthropic` 13.0.0 and can still fail once the program runs. Each one in use goes to 1.0.0, which requires `Anthropic` 13.0.0, together with the main package.

**"Any Claude model on Amazon Bedrock can use the new version."** Bedrock offers `2026-10-21` for Claude 4.7 and later models only. A Bedrock call to a model numbered 4.6 or lower has to be switched to a Claude 4.7 or later model first, and until then it stays on the API version it uses today.